# The shape of a sampling result in MCP

Sampling in the Model Context Protocol (MCP) lets a server ask the client to run a language model on its behalf. The server sends a `sampling/createMessage` request, and the client answers with a `CreateMessageResult`. In schema version 2026-07-28 that result is defined as follows:

```ts
interface CreateMessageResult {
  model: string;
  stopReason?: string;
  role: Role;
  content: SamplingMessageContentBlock | SamplingMessageContentBlock[];
  _meta?: MetaObject;
}
```

Three of the five fields are mandatory: `model`, `role` and `content`. The `model` string names the model that generated the message. The other two, `stopReason` and `_meta`, may be absent.

Most of the structure comes from `SamplingMessage`, the type that describes a message issued to or received from an LLM API. `CreateMessageResult` inherits `role`, `content` and `_meta` from it and adds `model` and `stopReason`. The `content` field has two legal forms, either one `SamplingMessageContentBlock` or an array of such blocks.

A plain text answer uses the single-block form:

```json
{
  "role": "assistant",
  "content": {
    "type": "text",
    "text": "The capital of France is Paris."
  },
  "model": "claude-3-sonnet-20240307",
  "stopReason": "endTurn"
}
```

Here `"endTurn"` marks the natural end of the assistant's turn. A final answer written after tool use looks the same, with one text block and a `stopReason` of `"endTurn"`.

`CreateMessageResult` is deprecated as of protocol version 2026-07-28 under SEP-2577, together with the model selection types `ModelHint` and `ModelPreferences`. All three stay in the specification for at least twelve months, and the deprecated features registry tracks them.